**`client.Beta.Messages.Thread<T>(...)` and Java's `outputConfig`**

`client.Beta.Messages.Thread<T>(...)` is the C# SDK call that builds a message thread helper for typed structured output from Claude. Java expresses the same intent by creating the helper with `thread(...)` together with `outputConfig(MyClass.class)`.

```csharp
client.Beta.Messages.Thread<T>(...)
```

Message threads are in beta under the `message-threads-2026-08-12` header and keep a conversation on the server for a short time. Both languages tie the format to the helper's creation, and a subsequent turn has no way to alter it.